**Q: I wrap every network call in automatic retries and disable the button after the first click. Should I do the same for `app.sendMessage` in my MCP App?**

Do neither here. An MCP App shouldn't retry `app.sendMessage` in code. It should keep the control that sends the message usable, so that the user is the one who tries again. Two pacing behaviors in Claude work against a retry loop. Claude can refuse messages that your app sends quickly one after another, and after the user declines a message, Claude can refuse later messages for a short time. Send one message when the user clicks or presses a key, show a status for the result, and leave the button available for the next attempt.